**Q: Does my app need to count tokens after each tool call and report the remainder to Claude Haiku 4.5?**

No. Claude Haiku 4.5 and Claude Sonnet 4.5 have context awareness, which means that they track their remaining context window, and it works with nothing to enable. The Claude API injects the tags itself. The total goes in the system prompt of every request:

```xml
<budget:token_budget>200000</budget:token_budget>
```

An update follows each tool call:

```xml
<system_warning>Token usage: 35000/200000; 165000 remaining</system_warning>
```

You never send these tags yourself. No other model receives them, so don't expect them on Claude Haiku 5.5 or any Opus model. Claude Sonnet 4.5 is retired on Anthropic-operated platforms.